**Top-level `search_result` plus a `text` question**

A top-level `search_result` block is citable content placed straight into a user message of the Claude Messages API. It may share that message with any other content block. The common layout puts the results first and a `text` block with the question after them; image or document blocks can be added to the same array. Managed Agents differs, taking search results only in tool results. In the Python SDK:

```python
from anthropic.types import SearchResultBlockParam, TextBlockParam

message = {
    "role": "user",
    "content": [
        SearchResultBlockParam(
            type="search_result",
            source="https://docs.company.com/limits",
            title="Storage Limits",
            content=[TextBlockParam(type="text", text="Each workspace stores up to 50 projects.")],
            citations={"enabled": True},
        ),
        TextBlockParam(type="text", text="How many projects can I keep?"),
    ],
}
```